**Briefing: Advance channel setup in Claude Tag (beta, Oct 20, 2026)**

Anthropic's Claude changelog carried an entry dated Oct 20, 2026, titled "Set up Claude for a public Slack channel before it joins." The entry is labeled Beta. It concerns Claude Tag, whose admin settings are where Claude is set up for Slack channels.

*What changed.* An admin can now prepare Claude for a public Slack channel ahead of Claude's arrival in it. The changelog summarizes the feature this way: "Search for any public channel in Claude Tag's admin settings and set Claude up for it before it joins." The search finds a public channel even if Claude hasn't joined it yet.

*When the settings take effect.* Settings made in advance apply once someone adds Claude to the channel in Slack. Configuring the channel and adding Claude to it are therefore two separate steps, one in the admin settings and one in Slack.

*Who it is for.* The changelog files the feature under three labels. The surface is Slack, the department is IT and admins, and the account types are Team and Enterprise.

*Scope to keep in mind.* The announcement speaks only of public channels, and it marked the feature as a beta on the date it was published.